**Do old thinking blocks get counted when I count tokens for a multi-turn chat?**

*My conversation history with Claude includes thinking blocks from earlier assistant replies. If I pass all of it to `client.messages.count_tokens`, are those blocks part of the number I get back?*

That depends on the `model` in the request. Some Claude models keep thinking blocks from all prior turns, and on those models the earlier thinking is included in `input_tokens`. Other models keep only the last turn. For them, the API strips thinking blocks from previous assistant turns, so those blocks add nothing to the count. Before reasoning about the size of a long history with thinking, find out which of the two behaviors your model has.